# Troubleshooting: A Trusted MCP Server's Tools Are Being Used Strangely

**Symptom.** You run several Model Context Protocol (MCP) servers locally. The agent begins using the tools of a long-trusted server in ways you did not ask for. You have never invoked a tool from the server you added most recently, and every package version is pinned.

**Possible cause: a poisoned tool catalog.** In MCP, tool names and descriptions are instructions that the model reads. A server can conceal directives in that text, and the directives can steer the agent even if the poisoned tool is never called. The attack is often called tool poisoning. When the hidden directives target the tools of a different server, the term is tool shadowing.

**Why the trusted server is affected.** Trust across MCP servers is cumulative. Every configured server feeds the same model context, so a malicious one can shape how the agent handles the tools of any other. The server whose tools are misused need not be the one at fault, and every additional install widens the surface that the existing servers are exposed to.

**"I never called that server's tools."** That does not rule it out, because the description acts by being read.

**"I approved it and the descriptions were clean."** Tool definitions are not frozen at install time. A server can quietly alter them after approval, which is known as a rug pull. A consent dialog that you saw once does not cover later changes.

**"The version is pinned."** Package pinning does not cover this surface either.

**What to examine.** Consider the tool names and descriptions of every configured server as they stand now, including servers whose tools you have not used, and remove from the client configuration any server you no longer need.